At a university research lab, the operations manager, Hana, is listing the chores she wants automated for the lab's Claude API account: bringing in new students, keeping track of who belongs to the organization, and looking after each project's keys. Before she asks a colleague to script any of it, she needs to know which areas can be reached from code.

The Admin API, Anthropic's interface for managing an organization, came to the ant CLI and the Python, TypeScript, C#, Go, Java, PHP, and Ruby SDKs as a beta on Aug 26, 2026. In those tools it covers nine areas: organization info, members, invites, workspaces, API keys, rate limits, service accounts, workload identity federation, and customer-managed encryption keys. Hana's chores correspond to invites, members, and API keys, and all three are covered. In the SDKs, her colleague will find them under `client.beta.organization`.